**`json.loads(text.strip())` for cleaning Claude's JSON**

`json.loads(text.strip())` is the Python cleanup step that the Claude Academy course "Claude with Google Cloud's Vertex AI" applies to JSON returned by Claude. It follows the prefill and stop sequence technique, in which the developer writes the start of Claude's reply and names a string that ends it. The returned `text` might carry extra newlines, so the line strips the text and then parses it, which also validates it as JSON.

```python
import json

# Parse as JSON to validate and format
parsed_json = json.loads(text.strip())
```